**Q: Our product team is drowning in customer feedback. Is there a ready-made Claude workflow that turns it into something we can bring to roadmap review?**

Yes. Claude Academy has a use case called "Feedback synthesis to prioritized themes," which takes about 10 minutes and runs in Claude Cowork. It is aimed at product teams. Claude clusters the raw customer feedback into a small set of themes, quantifies each theme, and attaches a customer quote to it. The output is a one-page Voice of Customer brief, meaning a summary of what customers are saying, written for roadmap review.